**Can my Ruby specs keep asserting on `BedrockClient::DEFAULT_VERSION`?**

*A couple of our tests compare a value with `Anthropic::BedrockClient::DEFAULT_VERSION`, and one does the same for Vertex. We're about to bump the Claude gem to the release for API version `2026-10-21`.*

They can't. The Claude API Ruby SDK release for API version `2026-10-21` removes both of these constants:

```ruby
Anthropic::BedrockClient::DEFAULT_VERSION
Anthropic::VertexClient::DEFAULT_VERSION
```

Any Ruby code that names either one has to change as part of the upgrade, whether it is a spec, an initializer, or a log line. Search the whole project for `DEFAULT_VERSION` before you bump the gem, then delete or rewrite each reference to the Bedrock or Vertex constant so that nothing depends on it.